Covered Models, such as Claude Fable 5, are Anthropic models that require 30-day data retention. Access to a newly released Covered Model rolls out in stages on subscription and seat-based Enterprise plans, so the model may not appear for a given organization right away. No configuration change is needed in that case. Separately, some Covered Models are available only to approved partners under limited access programs.